**A list that stays fixed and stands alone**

Complete, contained in a single file, and unchanging: these terms describe what an approved platform reads from the Claude API's beta route `GET /v1/user_profiles/eligibility_lists/{eligibility_list_id}`. Because the content is never altered, a given `elst_...` ID keeps referring to the same set of organizations, namely those Anthropic determined meet one policy's definition. Because it is complete, it is the whole list rather than a part. The thing with these properties is an eligibility list version, represented as `BetaEligibilityList`.